**Q: Vibecode still needs a laptop at some point, right? Phone for the idea, desktop for the real work?**

No. According to Anthropic's case study on Vibecode, the company used Claude to enable software development 100% via mobile app, with no desktop required. The case study credits Vibecode with creating the first mobile-native app builder, one that eliminates the need for computers or coding knowledge. In practice, a person designs, builds, and publishes the app from the phone by conversing with Claude. Someone who owns no computer and has never written code is therefore within the audience that Vibecode built the product for.